Hana, an operations analyst, has sketched a workshop agent that prepares briefings, but it has no records to read. Her workaround so far is pasting sample records into the prompt, and she doesn't know how real sample files should be laid out.

In Anthropic's agent-sdk-workshop repository, a breakout (a workshop agent for one use case) gets its mock data from JSON files in its own `data/` directory. For a breakout at `02-breakouts/my-agent`, that is `02-breakouts/my-agent/data/`, which is empty after copying the template. The files should match the tool categories the agent will use, the ones listed under `TOOL_CATEGORIES` in `config.py`. Hana doesn't need to guess the format: the data shapes are described in `02-breakouts/freeform/data/README.md`, and she can write her JSON files to follow them.